**An eval turns thinking fixes into a measured loop**

With an eval in place, a project losing `thinking` blocks on Opus 5.5 or Claude Mythos 5.1 can work through its preserved-thinking breaks iteratively. These breaks occur when the Claude API finds that content before a block was altered. The routine is to apply a single change, observe the drop count, retain the change or revert it, and start the next round. The `/claude-api` subcommand that runs this hill-climb is `hillclimb`; having the eval is its precondition.